Every quarter, the Community and Core Maintainer Group receives a status update from each Model Context Protocol (MCP) Working Group. Between updates, at least one Core Maintainer is asked for ongoing feedback on where the group is heading, decisions that are stuck reach the Core Maintainers with clear context attached, and the group's roadmap is maintained. SEP-2149, created 2025-01-15 and in Final status, lists these four tasks as additional responsibilities of Working Group Leads rather than of all group leaders.